**Where to put instructions for PR Steward on self-hosted runners**

Put your instructions on the repository's default branch if you want them followed while PR Steward works on pull requests in a self-hosted environment. Three other locations won't work there. Files stored on the runner itself are skipped, whether a `CLAUDE.md` or a rules file. So are the copies in the runner's checkout of the pull request. The third is a managed `CLAUDE.md`, which PR Steward also leaves unloaded when it is self-hosted.